**Output got worse after we pointed our existing skills at Claude Fable 5. Same instructions that worked fine on the previous model. What's going on?**

The instructions themselves may be the cause. Skills, the reusable instruction sets you give an agent, are often too prescriptive for Claude Fable 5 when they were developed for prior models, and that can degrade output quality. The recommended fix is to refactor your existing prompts and skills. Review each older instruction, look at how Claude Fable 5 performs by default without it, and consider removing it if the default is better. Removal is conditional on that comparison, so there is no need to delete everything at once. A capability jump like this one is also a good moment to re-evaluate which tools and guardrails you still need.